**An attachment timeline that comes out scrambled**

A developer at an events company shows each claude.ai project's attachments as a timeline, printing them in the order the response delivers. Most projects look right, with the oldest file first. A few appear out of date order.

The Compliance API, whose project endpoints serve Claude Enterprise organizations, has defined sort orders. List projects sorts by creation date ascending. List project attachments sorts by `created_at` ascending and breaks ties by `id`. The exception is a project in the new projects experience, in which Claude runs the work in remote sessions: its attachments are sorted by file path instead of `created_at`.

That exception accounts for timelines that follow paths instead of dates. The timeline code shouldn't treat response order as chronological for every project. To display by date, it should collect all pages of attachments for the project and then order them itself.